Switching off a key in your own Azure Key Vault, Google Cloud KMS or AWS KMS account can leave Anthropic unable to decrypt the Claude Platform data under that key within about an hour. This works because the encryption is done by Anthropic while the key is held by you. The cutoff applies only to what the key protects, so a small set of records outside its coverage isn't affected. The arrangement is called a customer-managed key, or CMEK, and it is attached to workspaces in the Claude Console.